Sofia deployed her customer-facing agent as serverless functions. She saves each conversation's identifier in her database, yet a follow-up that lands on a fresh instance can't pick up the earlier conversation. On her laptop, the same code worked.

The ID alone isn't enough. The Claude Agent SDK writes each session, meaning the conversation history, to local disk, by default under `~/.claude/projects/<encoded-cwd>/*.jsonl`. Resuming by ID looks for that file on the current machine, and a different host doesn't have it.

For resuming across machines or in serverless environments, the feature to use is a `SessionStore` adapter, which mirrors session transcripts to shared storage. Sofia keeps capturing `session_id` from the result message and passing it to the `resume` option, and the adapter handles getting the transcripts into shared storage. The same approach fits an app whose requests are spread over several servers.